Eight months of work on a board-game rules explainer live in a single Claude Platform workspace. Its developer, Anouk, expects that connecting the studio's own Google Cloud key will bring all of that history under the new key.

It will not. Customer-managed encryption keys (CMEK) with Google Cloud KMS do not move data that is already in a workspace: existing data stays under Anthropic's key. For that reason, a new workspace is the ideal place to use the customer's key. Anouk should set up a fresh Claude Platform workspace for the explainer rather than reuse the old one.

One more condition applies to whichever workspace she picks. For CMEK on Claude Platform, the workspace has to be one that retains data, so she should confirm that before going further with the setup.